Renée is a cloud engineer at an energy company that uses Claude on Google Cloud in the Anthropic managed setup. She works with gcloud all day and wants to see which workspaces are on one of her telemetry destinations' lists.

For Google Cloud (Anthropic managed), the List Telemetry Destination Workspaces call from the Claude API's beta organization section goes through `claude.googleapis.com` and authenticates with a gcloud application-default access token:

```bash
curl https://claude.googleapis.com/v1/projects/$ANTHROPIC_GOOGLE_CLOUD_PROJECT/locations/global/claudeOrganization/invoke/v1/organizations/telemetry_destinations/$DESTINATION_ID/workspaces \
    -H 'anthropic-version: 2026-10-21' \
    -H "Authorization: Bearer $(gcloud auth application-default print-access-token)"
```

Renée sets `ANTHROPIC_GOOGLE_CLOUD_PROJECT` to her project and `DESTINATION_ID` to the `tdst_...` ID. The path uses the `global` location and `claudeOrganization/invoke` before the usual endpoint path. The shell runs the gcloud command inline and sends its token as the bearer credential.